`BetaNoBillingWorkspaceRole` is the type of the `workspace_role` body parameter on the Claude API's beta endpoint `POST /v1/organizations/workspaces/{workspace_id}/service_accounts`, which adds a service account to a workspace. It names the role that the service account receives in that workspace and takes one of four values:

- `"workspace_admin"`
- `"workspace_developer"`
- `"workspace_restricted_developer"`
- `"workspace_user"`